CMA_gate_human_in_the_loop is a guided tutorial for Claude Managed Agents (CMA) that builds expense approval with a human in the loop. The approval flow is implemented through two custom tools:

```
decide()
escalate()
```

The tutorial also teaches what the launch-your-agent skill's example bank calls "the `requires_action` idle bounce". It belongs to a set of official Anthropic tutorials that each cover one primitive end to end.